The unattended loop and the planner agent are two of the next-layer patterns listed in the README of anthropics/cwc-long-running-agents. The unattended loop caps session length and has an outer script start the next session, cycling through pick next feature, build, evaluate and reset; the `ralph-loop` plugin is a reference for it. The planner agent is a first session that expands a one-line ask into a `BUILD_PLAN.md`, which the loop then runs against.